**Q: When Claude for Manufacturing adapts a prior part's model, I have to open that model myself, and it checks afterwards that nothing changed. Have I got that right?**

Yes on both counts. In the sequence used by `design-space-explore` and `rfq-to-quote` path B, the user opens the prior model in Fusion; opening it from the hub by script is not verified. A read-only call then collects the open document's name, document reference, version number and unsaved changes.

After the run, the prior model's version is read again, also read-only, to confirm it did not move. A moved version stops the run. In between, parameter changes go only into a copy saved as a new document. The sequence has not been run through the connector in the repository.